**Porkbun MCP Server Tools Compared: Looking Up, Reading and Changing**

The Claude marketplace listing for the Porkbun plugin, which is Porkbun's official MCP (Model Context Protocol) server, names 24 tools. They can be sorted by whether they look something up, read a domain's configuration, or make a change.

| Group | Tools |
|---|---|
| Lookup and account | `ping`, `check_domain`, `get_registration_requirements`, `get_pricing`, `list_marketplace`, `list_domains`, `get_domain`, `get_balance`, `get_api_settings` |
| Reading domain configuration | `get_nameservers`, `list_dns_records`, `list_dnssec_records`, `list_url_forwards`, `list_glue_records`, `list_transfers`, `get_transfer_status`, `get_ssl_bundle`, `get_contacts` |
| Making changes | `register_domain`, `renew_domain`, `transfer_domain`, `update_auto_renew`, `update_nameservers`, `update_contacts` |

The first two groups hold nine tools each and the third holds six. Apart from `ping` and `check_domain`, every name in the first two groups begins with `get_` or `list_`. Names in the third group start with a verb of action: register, renew, transfer or update.

Several subjects appear on both the reading side and the changing side. Nameservers have `get_nameservers` and `update_nameservers`. Contacts have `get_contacts` and `update_contacts`. Transfers have `list_transfers` and `get_transfer_status` for reading and `transfer_domain` for the change itself.

Write tools carry a safeguard for repeated calls. According to the listing, which calls the server built for autonomous use, they attach an `Idempotency-Key` so that retries never double-charge. Idempotency means that repeating a request has the same effect as sending it once.